An empty entry and an absent entry are different things when a self-hosted Claude Managed Agents server is deployed on Kubernetes. A deployment that goes without a credentials encryption key, which `store.allow_unencrypted_credentials: true` permits in some cases, still has to list the key's variable in the Secret with the server's keys, and may leave its value blank. The entry's name is `CMA_STORE__CREDENTIALS_ENCRYPTION_KEY`.